**Add Session Resource with curl on api.anthropic.com**

Add Session Resource, a beta Claude API endpoint, adds a previously uploaded file to a Managed Agents session. This curl command calls it, reading the session ID from `$SESSION_ID` and sending `$ANTHROPIC_API_KEY` as a bearer token:

```bash
curl https://api.anthropic.com/v1/sessions/$SESSION_ID/resources \
    -H 'Content-Type: application/json' \
    -H 'anthropic-version: 2026-10-21' \
    -H 'anthropic-beta: managed-agents-2026-04-01' \
    -H "Authorization: Bearer $ANTHROPIC_API_KEY" \
    -d '{
          "file_id": "file_011CNha8iCJcU1wXNR6q4V8w",
          "type": "file",
          "mount_path": "/uploads/receipt.pdf"
        }'
```

The body mounts the file at `/uploads/receipt.pdf` in the container.